`awsCredentialExport` in Claude Code received a time limit in version 2.1.332. It now times out after 10 minutes. Before that release it had no such limit and would wait forever, so the change, listed in the Claude Code changelog under 2.1.332, replaces an unbounded wait with a fixed 10-minute one.